Before resending a request that the Compliance API refused despite valid syntax, look at two places in the error body. The message names the usual causes, which are a rejected parameter, a rejected header or an API that is not enabled, and fixing the named cause allows a resend. The field `error.details.error_code` flags special cases: a new key is needed for `api_key_not_restricted_to_organization`, and an identical request must not follow `transcript_page_read_limit_exceeded`. All of these arrive under status 400 Bad Request.